**Handling an unspecific request for TRES settings**

A request like "show me the settings" does not say which part of the TRES Finance configuration the user wants. In that case Claude is instructed to present ten categories, each explained in plain language: Platform Collection, Reports, Reconciliation, Staking, Dashboard & Features, ERP Integration, Pricing, Internal Transfers, Commit Pipeline and Cost Basis. This guidance is part of `tres-settings-management`, a skill in the TRES Finance plugin for Claude Code.